**Q: Two TRES Finance rollup rules match the same sub-transaction. Which one gets it, and why isn't that treated as an error?**

The outcome is consistent, which is why it isn't blocking. As the tres-rollup-review skill in the TRES Finance plugin for Claude Code describes it, the engine processes rollup rules one by one, ordered by id (the primary key). A sub-transaction that matches multiple rules is therefore always claimed by the same rule. Because of this ordering, the skill reports overlap between Active or Pending rules, or between candidates, as a note for the user's awareness instead of dropping a rule or requiring that it be split.